**`created_at.*` and `updated_at.*` filters in org-wide queries**

The `created_at.*` and `updated_at.*` time filters of the Claude API compliance endpoint `GET /v1/compliance/apps/chats` are tied to the sort key when a query is org-wide, that is, when it has no `user_ids[]`. In such a query, `created_at.*` filters require `order_by=created_at`, and `updated_at.*` filters require `order_by=updated_at`. Because `created_at` is the default sort key, an org-wide request with an `updated_at.*` filter has to set `order_by=updated_at` explicitly.